A project manager tracking an agent refactor keeps asking the same thing in standup: how do we know this phase is actually finished? The single-agent-loop skill in Anthropic's anthropics/single-agent-loop-kit repository, which moves a multi-agent system toward one loop, gives each of its steps a finish line.

The audit is done when the person has seen the inventory and agreed the verdicts. The baseline is done when the current system has a score the person trusts. Merge is done once one pair of subagents is merged and compared. Fold, which turns a subagent into a skill and tools in the main agent, is done once one subagent is folded and compared. Keep as a tool is done once one kept subagent is called as a tool and compared. Upkeep ends when the prompt, skills and ownership rules are tidy.